**Who was actually using Salesforce in Claude when it was announced?**

In its announcement of Salesforce in Claude, Anthropic named three of its customers that had deployed the plugin to their organizations: GitLab, Siemens, and Legora. Anthropic also said that 14,000 Salesforce sellers were using it in their work. These figures are Anthropic's own, given when it released the plugin in beta. Salesforce in Claude was built with Salesforce and brings a seller's accounts, opportunities, and pipeline into Claude under that seller's existing Salesforce permissions.